With a deadline approaching, a junior banker seconded to a research desk asks Claude to assemble the final report now, although the charts have not been made, and suggests leaving gaps to fill later. The initiating-coverage skill in Anthropic's financial-services repository does not allow that route. Its instructions for Task 5 (Report Assembly) say that if any of Tasks 1, 2, 3 or 4 is not complete, Claude should stop immediately and tell the user which tasks need to be completed first, in this case Task 4, the charts. The instructions forbid creating placeholder content, substituting missing sections or assembling an incomplete report. The reason given is that the report requires all inputs to be publication-ready.